# Worked example: scoping an admin console on the Anthropic Python SDK

A platform team lists four screens for an internal console and checks each against the release history of the Anthropic Python SDK.

**Screen 1: spend by project.** Version 2.20.0 (2026-12-10) added filtering and grouping by claude.ai Project to the usage and cost reports. It added the same two operations for Project tags, and gave the Admin API support for Project tags themselves.

**Screen 2: connectors.** Connectors, Connector Requests and Connector Request Blocks joined the Admin API in version 2.19.0 (2026-12-09).

**Screen 3: network and Claude Tag settings.** Version 2.19.0 also brought support for two IP allowlist operations, reading it and replacing it, plus endpoints for Claude Tag Bundle repositories and plugins.

**Screen 4: workspace editor.** This screen creates and updates workspaces, so it handles `baa_confirmation_required`, the error that 2.19.0 added to both operations.

The team then reviews the remaining errors from 2.19.0. `compliance_api_in_use` belongs to compliance settings updates and `inference_geo_required` to messages, and the console performs neither, so both stay out of scope. The shared error handler records the others by name: `linked_billing_required`, `media_download_failed`, `media_processing_failed`, and the codes for JSON value and document text limits.

**Result.** Screens 2 to 4 work from 2.19.0, while screen 1 needs 2.20.0. The console pins 2.20.0 or later.